A paralegal named Devon is preparing a short vendor summary for the partners at his firm, who are considering Claude for drafting work. One line of his template asks what kind of paperwork a government body must present before the vendor releases customer information, and he wants a concrete example.

Anthropic's policy for handling government requests gives him one. Anthropic discloses information about its customers or end users to a government only in accordance with valid legal process, and a validly issued subpoena or warrant is an example of such process. These two documents are illustrations of the standard, so Devon should write "for example" before them.

His summary should also record the exception: an emergency that Anthropic believes may result in imminent physical harm or death, where handing over the information without delay may avert it.